Darnell leads a small mobile team and moves between several machines. His habit for learning who is paying for his Claude Code sessions is to wait for the monthly bills and compare them, which tells him about a mistake long after it happened.

Claude Code has a direct answer in the `/status` command. Typed inside a Claude Code session, it displays the authentication method that is active at that moment:

```
/status
```

That output tells Darnell whether an API key from the `ANTHROPIC_API_KEY` environment variable is in use or whether his Claude subscription is. The difference matters because Claude Code gives an environment key priority over a subscription login and bills the key's account at API pay-as-you-go rates. Running `/status` periodically is a recommended practice, so he can make it a routine check on each machine.